A nightly Java job that categorizes expense reports has its settings split in two. The operations team sets the Claude API address through `ANTHROPIC_BASE_URL`, while the job loads its API key in code at startup. The developer believes he must choose between fully external and fully manual setup.

The Anthropic Java SDK lets one client use both approaches. Calling `.fromEnv()` on the builder pulls in configuration from system properties or environment variables, and manual settings are chained on the same builder:

```java
AnthropicClient client = AnthropicOkHttpClient.builder()
    .fromEnv()
    .apiKey("my-anthropic-api-key")
    .build();
```

This form differs from the one-line `AnthropicOkHttpClient.fromEnv()`, which returns a finished client. Here `.fromEnv()` comes after `builder()`, so further calls such as `apiKey()` can follow before `build()`. The expense job takes its base URL from the environment and passes its loaded key in place of the placeholder.